The `connect` subcommand of `ant beta:sessions` gives you a chat view of a Claude Managed Agents session inside the terminal. It takes the session's ID, here stored in `SESSION_ID`:

```bash
ant beta:sessions connect "$SESSION_ID"
```

You type messages in that view and read the agent's replies there, so the command needs an interactive terminal. Ctrl+C exits the chat, while the session itself continues to run. On a self-hosted server, use the terminal whose environment variables point the `ant` CLI at that server.